A data analyst at an aid agency spends about a week working through each batch of market figures, and she would like both a faster result and code she can keep using afterward. She asks a colleague whether anyone in the sector has managed both.

Her colleague points to Prosper Global, a global humanitarian organization whose use of Claude is described in a customer story on claude.com. According to that story, a market dataset analysis for Prosper Global's Sudan research went from about a week to a day and a half with Claude. The work also left something behind, because the processing script for that analysis was put into production. The story lists this result among the gains on Prosper Global's monitoring, evaluation, and learning (MEL) side, next to a research design estimated at roughly 280 person-hours that was completed in about 20.